A sailing school's trip-planning agent is being built on Amazon Bedrock. For the calls that store the agent's notes, the developer is adapting a friend's raw HTTP example that was written for the Claude API, and asks whether its opt-in value carries over unchanged.

It doesn't. The beta header value for memory store endpoints, which belong to the agent memory beta, depends on the platform:

| Platform | Memory store endpoints take |
| --- | --- |
| Claude Managed Agents for Amazon Bedrock | `managed-agents-2026-04-01` |
| Claude API (`/v1/memory_stores` and sub-resources) | `agent-memory-2026-07-22` |

On Claude Managed Agents for Amazon Bedrock, the developer swaps the friend's `agent-memory-2026-07-22` for `managed-agents-2026-04-01`. Code that targets both platforms should choose one value per platform, because on the Claude API a memory store request that includes both values returns a `400` error.